# The life of one reminder, stage by stage

A travel-planning app on the Claude Messages API appends this message after a user's question. It uses the beta header `mid-conversation-system-clear-at-2026-08-21`.

```json
{
  "role": "system",
  "clear_at": "next_user_message",
  "content": "Local time is 21:40. Suggest only places that are still open."
}
```

**Stage 1: rendered.** No `user` message follows it, so the model receives the text. The app's prompt cache breakpoint sits on the last block of the user's question, directly before the reminder.

**Stage 2: still rendered.** The assistant turn runs a server-side tool loop and pauses with `pause_turn`. The app continues the turn. Only a later user message clears a turn-scoped message, and neither the continuation nor the server-side loop adds one, so the reminder stays in view.

**Stage 3: cleared.** The assistant finishes and the traveler replies. From this request on, the reminder renders nothing and adds no input tokens to the response's usage or to a token count. The breakpoint on the original question still matches, as would any earlier one. With the breakpoint on that question, only the assistant turn between the reminder and the new reply is reprocessed.

**Stage 4: carried along.** The cleared message remains history and is resent exactly as written, 21:40 included. Refreshing the time, removing the message or altering when it clears makes every later thinking block fail the prefix check on models with preserved thinking, and the request can get a 400 error.

One constraint holds through all four stages. The placement rules for system messages with content apply whether or not the message has cleared, so an `assistant` turn must separate it from the next `user` message. A `user` message directly after it returns a 400 error.